A podcast-hosting startup has just issued a replacement GitHub token, but an agent session cleaning up its audio pipeline was started with the old one. The developer wants the new token in place without abandoning the session.

Claude Managed Agents (beta) supports rotating the authorization token of a mounted repository on a running session. In the Python SDK this takes two calls. First list the session's resources to find the repository's resource ID, then update that resource:

```python
listed = client.beta.sessions.resources.list(session.id)
repo_resource_id = listed.data[0].id  # "sesrsc_01ABC..."

client.beta.sessions.resources.update(
    repo_resource_id,
    session_id=session.id,
    authorization_token="ghp_your_new_github_token",
)
```

The resource ID goes first as a positional argument, while `session_id` and `authorization_token` are keyword arguments. `listed.data[0]` is the first resource in the list, so a session with several resources needs the matching entry. A fine-grained personal access token with minimum permissions is the recommended replacement.